When a platform resells Claude access to another company and registers that company as a user profile through the beta `POST /v1/user_profiles` endpoint of the Claude API, it marks the profile as `passthrough`. A profile for a single person using the platform's product is `application`, which is also what the platform gets by leaving the value out. The parameter that holds this choice is `access_type`. A profile returned under the legacy `user-profiles-2026-03-24` beta header does not include the field.

```json
{ "access_type": "application" }
```